**A `404` that comes from a missing header**

A `404` from `POST /v1/organizations/connector_request_blocks/{directory_connector_id}` can look as though the path is wrong, yet one cause is an omitted header. Without `anthropic-beta: ce-connectors-2026-09-16`, the Claude API responds just as it would for an endpoint that does not exist. The header has to be on each request. This path is Set Connector Request Block, in the beta Connectors API for Claude Enterprise organizations. It also answers `404` for a connector that the connector directory does not list and show to the organization.